A travel assistant has a search tool for ferry timetables and runs at the `low` effort level. After its developer moves it from Claude Fable 5 to Claude Fable 5.1, the logs show fewer searches, and some timetable questions get answers drawn from the model's memory.

The pattern matches a difference between the two models. At `low` effort, Claude Fable 5.1 calls a search or retrieval tool less readily than Claude Fable 5 does, and it is more inclined to answer from what it remembers.

Raising effort for the entire conversation isn't always necessary. Claude Platform lets you change effort mid-conversation, and in some cases the simplest fix is to raise it only on the affected turns. Here, the developer would raise effort on turns that ask about timetables and leave the rest at `low`. In other cases, a system prompt nudge toward verifying names by search helps.